**Q: I turned on the Windows profile read grant in Anthropic's Sandbox Runtime so my tools could run. I assume they can now write their caches into my real `AppData` too?**

No. In the Windows alpha of the Anthropic Sandbox Runtime (srt), the profile read grant lets sandboxed commands read listed directories of your user profile, and it gives no write access at all. Sandboxed commands still write only where `filesystem.allowWrite` says they may.

Caches go somewhere else. The sandboxed process keeps its own `USERPROFILE`, `HOME`, `APPDATA`, `LOCALAPPDATA`, `TEMP` and `TMP`, and tools write their caches under those locations.